**Can a usage query leave out its end time?**

Yes, provided the query has no time buckets. A start date ten days ago then runs up to the present, while a start date three months ago runs for 31 days, since the earlier of those two endpoints applies. A daily, hourly, or per-minute series is different: choosing a `time_bucket_width` makes the end time mandatory. In the beta Usage and Cost Analytics API for Claude, this end time is the `ending_at` parameter, an exclusive bound. Grouping by claude.ai project or project tag adds separate rules for it.